Before approving a new gem, the lead of a ski rental booking system asks two things: will it pull extra type-checking code into production, and will the team's static checker still understand it?

For the Anthropic Ruby SDK (the `anthropic` gem, for Ruby 3.2.0 or higher), the answers are favorable. The library has no dependency on `sorbet-runtime`, and it provides comprehensive RBI definitions, the type definitions that Sorbet reads.

One consequence matters when writing code against the Claude API. Lacking `sorbet-runtime`, the SDK cannot provide `T::Enum` instances. Its enums are "tagged symbols," which are always primitives at runtime:

```ruby
puts(Anthropic::MessageCreateParams::ServiceTier::AUTO) # the symbol :auto
```

Code in the booking system should therefore treat an SDK enum constant as a Ruby symbol when it runs, and should not expect a `T::Enum` object. The tag shows up in the type that Sorbet reveals.